While styling draggable task tiles, a web developer wants concrete numbers and key bindings instead of "make it look polished". The Canopy build plan supplies them. It is the specification for a JIRA-like app, stored as `prompts/canopy/BUILD_PLAN.md` in Anthropic's archived repository anthropics/riv2025-long-horizon-coding-agent-demo.

An issue card on Canopy's Kanban board has 12px padding, a white background, an 8px border radius and a subtle shadow:

```
0 1px 3px rgba(0,0,0,0.1)
```

The card shows the issue type icon and issue key, a summary truncated at 2 lines, a story points badge if points are set, up to 3 labels as dots or pills, and a bottom row with the assignee avatar and due date or flags. Clicking the card opens the issue detail panel. From the keyboard, Enter opens the issue and Space selects it.